A podcast-production tool has an agent that saves show notes for later runs. One saved file is called `Guests.md` and another `guests.md`. The developer plans to run the agent's sandbox on a Mac and asks whether both files will sit side by side.

On a default Mac volume they will collide. In Claude Managed Agents (beta, Claude API), saved notes live in a memory store, which a self-hosted worker downloads to the host's filesystem. macOS volumes are case-insensitive by default, so two memory paths that differ only in upper and lower case collide there.

Anthropic recommends a case-sensitive filesystem for self-hosted workers that mount memory stores, precisely so that such paths stay distinct. The developer can host the worker on a case-sensitive POSIX filesystem. If the default macOS volume stays in use, memory paths need to differ by more than case.